"Please don't email the whole roster until I've seen it," reads the line a youth soccer league's developer added to the system prompt of its scheduling agent. She wants something firmer than a polite request: reading fixtures should go ahead freely, but a mass mailing should stop until the league secretary agrees.

Permission policies in Claude Managed Agents are the settings built for this. They control what happens to each tool call, with three possible treatments: the call is allowed, it waits for your approval, or it is checked by the server. Their reach includes the agent's built-in tools, its MCP tools and its custom tools, so the league's own mailing tool is covered. She can let fixture lookups be allowed and have the mailing tool's calls wait for approval.